# Troubleshooting Claude Tag: a connector fails after setup

A connector is the link that lets Claude use an outside service in the channels where it applies. These entries help a Claude Tag admin when a connector that was already set up does not work.

## Symptom: Claude says it can't reach a connected service

1. Begin with the checks at the top of the Troubleshoot Claude Tag setup page.
2. Under **Claude's access**, go to the **Channels** tab and open the page for the affected channel.
3. Confirm that the connector appears in that channel's **Claude's access** table.
4. Run the test again in a new thread.

## Symptom: the connection works in one channel and fails in another

The likely cause is scope. Either the connector doesn't apply to the failing channel, or the bundle that holds the connector doesn't. The **Claude's access** table on the failing channel's page shows whether the connector is listed there. The troubleshooting page covers this case under "A connection works in one channel but not another."

## Symptom: an authentication failure

Two different failures are easy to confuse, and they show up in different ways.

| What you see | What failed |
| :- | :- |
| Claude posts "I hit an authentication error and couldn't finish this turn" | Claude's own request did not pass an authentication check |
| A tool error inside Claude's reply | This is how a connected service's failing credential surfaces |

The quoted message therefore does not point at the credential you entered for a service. It has its own entry, under the same wording, on the troubleshooting page.